**Scope of the `policyHelper` sub-keys**

`policyHelper.path`, `policyHelper.timeoutMs` and `policyHelper.refreshIntervalMs` configure Claude Code's policy helper, the executable that computes managed settings. All three keys have Managed scope, meaning they belong to the settings an organization deploys. Claude Code reads them from the macOS plist, the Windows HKLM registry, or the managed settings file, in whichever place it reads the parent `policyHelper` key.

```json
{
  "policyHelper": {
    "path": "/usr/local/bin/claude-policy",
    "timeoutMs": 5000,
    "refreshIntervalMs": 300000
  }
}
```